Untagged spending suddenly grows in a toy manufacturer's cost report, starting the week that the design team upgraded its Claude project. Upgrading a classic project (ID `claude_proj_...`) creates a project with a separate `chan_` ID, and in this case the upgrade didn't copy the classic project's tags. In Claude Platform's usage and cost reports (beta, header `analytics-usage-cost-2026-08-24`), usage under the `chan_` ID from before a tag is set on that ID has no tag value in a report by project tag. Setting the tag on the `chan_` ID ends the gap but doesn't label that earlier usage.

To see the affected spending, filter for an empty tag value and group by project:

```
tags[claude_project][product_line][]=
group_by[]=claude_project_id
```

With an SDK or the `ant` CLI, pass an empty string as the tag value.